**Q: I'm new to legal research and often don't know where to begin. Can the Descrybe plugin for Claude help with the question itself, or only run searches?**

It can help with the question itself. The Descrybe Legal Engine listing in the Claude marketplace says that the Descrybe Connector, which gives Claude legal research tools for U.S. primary law, can help analyze a research question. The tool list includes one named `analyze_legal_question`. That tool sits alongside separate search tools, such as `search_cases_by_concept` and `search_laws_and_rules`, so analysis of the question is listed as its own capability and not merely as part of searching.